Sequential workflows, which pass work between AI agents along a predetermined path, should be avoided in three situations, according to Anthropic's "Building Effective AI Agents" guide. The first is a process with only a few stages that a single agent can accomplish effectively. The second is when agents need to collaborate rather than hand off work. The third is a workflow that requires backtracking or iteration.